**One-letter answers on Claude models that reject a final assistant message**

A quiz program gets a single letter from Claude Opus 4.5 by ending `messages` with the `assistant` text `The answer is (` and setting `max_tokens` to 1. On Claude Opus 5.6, that Messages API request returns a 400 error. Four changes migrate it away from the prefill:

1. Swap the model and delete the `assistant` message.
2. Use the `system` field to request just the letter.
3. Raise `max_tokens` to fit the entire response, thinking tokens included.
4. Take the letter from the `text` block as it is, without attaching `The answer is (` in front.